# Configuration review: `claudeAiImport` for a device refresh

**Proposed change.** An administrator wants users of Claude Desktop on third-party (3P) to move their data to replacement laptops with a zip file. The change replaces the managed-configuration value of `claudeAiImport` with:

```json
{"enabled": true}
```

The current value also sets `allowedOrganizationUuids`.

**Comment 1: export isn't enabled.** Export and import are two settings, and both are off by default. A move by zip file needs both fields:

```json
{"enabled": true, "exportEnabled": true}
```

**Comment 2: existing fields were dropped.** These two fields go alongside whatever is already set in `claudeAiImport`. They don't replace it.

**Comment 3: the existing field blocks this plan.** Setting `allowedOrganizationUuids` under `claudeAiImport` turns off import from a file. While it stays, the route is a copy: an administrator copies each user's application-data directory and related folders to the same paths on the new device. That option exists for devices that get their configuration from MDM, directly or through a bootstrap server, or from the Enterprise Admin Console.

**Comment 4: some users need a copy regardless.** Copy the data in any of these cases:

- The user has more than 20 GB of data or 5,000,000 files, where an export omits some files or stops.
- Claude Desktop won't open on the old device, so no export can be started.
- Policies don't let users save conversations and files to a zip file.

**Comment 5: review before enabling.** If the organization does turn on export and import, review what can leave and enter a device first.

**Verdict:** changes requested.